**One request-level switch for caching a growing transcript**

A developer building a tutoring app on the Claude API may want everything said so far to be cached, with the cached span extending after every exchange. Tagging a content block by hand on each turn is unnecessary for that. Setting `cache_control` once as a field of the request, alongside `messages` and not inside a block, makes the platform mark the final cacheable block as the breakpoint (the end of the cached prefix) and advance it as history accumulates. This behavior is called automatic caching, and it works on models and platforms that support it.

```json
"cache_control": {"type": "ephemeral"}
```